Selecting `error` mode makes the Claude Messages API refuse a request whose replayed thinking block no longer matches the history before it. You select it with `thinking.block_binding.prefix_mismatch_behavior` set to `"error"`, plus the beta header `thinking-binding-controls-2026-08-01`. The 400 begins:

```text
messages.7.content.0: Invalid `signature` in `thinking` block. The block is bound to a different conversation. Remove the block, or set `thinking.block_binding.prefix_mismatch_behavior` to "drop_block".
```

Rejection happens before any output is produced. Resending the identical body gets the identical failure.